**Q: My MCP server books trips, and right now it just errors out if the user never mentioned a phone number. I don't want to demand twenty fields at the start either. Is there a way to ask partway through?**

Use elicitation, a feature that Model Context Protocol (MCP) clients provide to servers. Elicitation lets a server pause its operation and request specific information from the user on demand. The server doesn't have to require everything up front, and it doesn't have to fail when data is missing.

Your booking server can start processing, find that the contact number is missing, and ask for it at that point. It can ask in the same way for a seat preference or a room type in order to finalize the booking. The client must have declared support for the elicitation mode that your server uses.